**Questions and answers: Brandfetch for Claude**

**What is Brandfetch in the context of Claude?**
It is a plugin with its own page in the Claude marketplace, found at claude.com/marketplace/plugins/brandfetch. The page introduces it with the line "Make everything Claude creates on-brand". The description that follows extends this to both appearance and language: Claude's creations should look on-brand and sound on-brand.

**How many tools does the Brandfetch plugin provide?**
There are six. In alphabetical order they are `brand_search`, `build_logo_urls`, `enrich_transaction`, `get_asset_base64`, `get_brand`, and `get_brand_context`.

**Is there a pattern in the tool names?**
Half of the six begin with `get_`: `get_asset_base64`, `get_brand`, and `get_brand_context`. The remaining three start with different words, namely `brand_search`, `build_logo_urls`, and `enrich_transaction`. Two names are easy to confuse, because `get_brand` and `get_brand_context` differ only by a suffix, yet the marketplace page lists them as separate tools.

**How many brands does the plugin's index cover?**
The marketplace listing reads "Backed by Brandfetch's index of 50M+ brands." The plus sign marks 50 million as a floor and not an exact count. The number is a claim made in the listing, and it describes an index that is Brandfetch's.

**Which numbers are worth remembering?**
Two figures summarize the Brandfetch listing: six tools for Claude, and 50M+ brands in the Brandfetch index that backs the plugin.